**Q: If Claude makes generative art for me with the algorithmic-art skill, what do I need in order to run the result? A local server?**

No server is needed. The algorithmic-art skill in Anthropic's GitHub repository anthropics/skills has Claude deliver the artwork as a single HTML artifact, an interactive page built with p5.js, and that page works immediately in three ways. Inside claude.ai it is displayed as an interactive artifact and runs instantly. Saved as a file, it opens in any browser. To share it, you send the HTML file, which is self-contained: the algorithm, the parameter controls and the UI are all inline. The one import the skill allows is the p5.js library itself, loaded from a CDN.